**`deploymentOrganizationUuid` in Claude Desktop on 3P**

`deploymentOrganizationUuid` ("Organization UUID") is a string key in the managed configuration of Claude Desktop on 3P (third-party deployments), available since version 1.2581.0. Its value is a UUID that the administrator generates. The UUID tags telemetry so that Anthropic support can find the organization's events, and users' local data is stored under it. It is not used for authentication. In deployments configured through the Admin Console, the value is set automatically.